Family trees uploaded to a genealogy site come in odd forms: some photographed sideways, one stitched into an image 8,500 pixels tall. The developer wonders whether telling Claude not to shrink pictures will break the sideways ones, and whether allowing shrinking will get the giant one accepted.

Both answers are no. In the Claude Messages API, an image block's `"transformations": {"oversized_image": "error"}` (or the default value, `"downsize"`) governs resizing and nothing else. Orientation correction and format conversion go ahead as usual. So does padding, the empty margin Claude adds on the bottom and right to reach a multiple of 28 pixels, which never discards content.

The hard limits are separate rejections: 8,000 px on the longest side, and a stricter per-image limit on requests that carry many images. Neither value gets an image past them, so the site must shrink the 8,500-pixel tree itself.